A hotel's HR business partner asks whether an assistant manager can go without overtime pay, and she wants to know how firm the answer is.

Step 3 of the wage-hour-qa skill, called "The flag," covers this in the employment-legal plugin of Anthropic's claude-for-legal repository. It tells Claude to say plainly when the answer is clear on the researched rule, when it is close, and when the law is in flux, such as a recent amendment whose effective date needs confirming. If Claude could not verify that the rule is current, it is to say so rather than guess.

For a close call, the sample wording reads: "The duties test is borderline — this role could go either way. Recommend classifying as non-exempt to be safe, or getting a formal opinion." A human makes the classification decision in borderline cases.